Choosing how many input tokens an app allows per Claude API request comes down to two questions: how much fits in the model, and how much one request may cost. The model's context window answers the first, since the limit has to stay below it with room for Claude's answer. The model's price per million input tokens answers the second. Both figures are listed for each model on the models overview page.